Polling on a schedule tells your team when Anthropic has added a Safety Case (an investigation request) or a Safety Notice file under Enterprise Frontier Safeguards (beta). The job lists two locations and alerts on each object that is new. In Google Cloud Storage those are `<organization ID>/review-cases/` and `<organization ID>/review-notices/`, named with your Anthropic organization ID and listed through `Objects: list` in the JSON API. In Amazon S3 they are `review-cases/` and `review-notices/`, and the job compares the previous run's result with the current output of `ListObjectsV2`.